The `alarms`, `notifications`, `offscreen`, and `downloads` permissions are among those required by the Claude in Chrome browser extension. `alarms` lets Claude run scheduled tasks at times the user chooses, such as checking a website at a set time every day. `notifications` lets it send a computer notification when a task finishes or the user must act. `offscreen` lets it play notification sounds in the background. `downloads` lets it download and open files from websites when asked to save or work with files in an automated workflow.